Is there a way to give Claude custom functions without coding the back-and-forth for each call? With the Claude API, the manual approach has the application read a `tool_use` block, run the function and send a follow-up request containing a `tool_result` block. Anthropic's SDK can take over that work: it executes the developer's tools and passes the results to Claude automatically. The SDK feature that does so is the tool runner.